A consultant is helping a design studio bring its existing documents into Zoom Docs. His tool has to upload files, turn them into new documents and check on progress, and he wonders whether one permission handles all three.

It takes three. The Zoom plugin for Claude, in the `anthropics/knowledge-work-plugins` repository, lists Zoom's classic OAuth scopes (the named permissions an app holds), and each task has its own:

- `docs_file_uploads:write` covers "Create file upload for docs import or attachments".
- `docs_import:write` covers "Create a new file by import".
- `docs_import:read` covers "Get file import status".

Every one of them also has an `:admin` variant: `docs_file_uploads:write:admin`, `docs_import:write:admin` and `docs_import:read:admin`. Each variant carries the same description and the same associated API as its plain form. The status check is listed only under the read scopes, so the consultant includes one of those as well.